In every language the `claude-api` Agent Skill supports, `/claude-api migrate` swaps old Claude model IDs for new ones. Typed SDK constants are included:

```text
Model.CLAUDE_OPUS_4_8 → Model.CLAUDE_OPUS_5_5
```

Editing starts only after a classification pass, in which the skill labels each file as a caller, a model definer or an opaque string reference.